**I always thought web search and code execution charges were folded into Claude's token costs. Can they be seen separately?**

They are reported separately. On `GET /v1/organizations/analytics/cost` in the Usage and Cost Analytics API, grouping by `cost_type` returns `web_search`, `code_execution` and `session_usage` as their own rows. Two more groupings sharpen the view:

```
GET /v1/organizations/analytics/cost
  ?group_by[]=cost_type
  &group_by[]=token_type
  &group_by[]=service_tier
```

`token_type` shows the cache split in money terms, and `service_tier` shows how much spend already goes through batches. A Claude Enterprise organization can't split by service tier, so drop that grouping there; the batch-share read doesn't apply to it. The `amount` values in every row are in cents.